**Managing whole servers on demand in an MCP host**

Progressive discovery is the Model Context Protocol (MCP) pattern in which a host application holds tool definitions back and loads them into the model's context only when they are needed. The same idea scales up from single tools to entire servers, and at that level it is called dynamic server management.

A host that manages servers dynamically does not connect to every configured server at startup. It keeps a registry that lists the available servers, each with a high-level description. A connection is opened only after the model decides that it needs what a particular server offers, and servers that have stopped being relevant to the current task are disconnected, which frees context.

One example flow uses three host-provided tools. The model calls `search_available_servers("CRM")`, and the host queries its registry and reports that a Salesforce server is available but not connected. The model then calls `enable_server("salesforce")`. The host sends the server `server/discover`, which returns supported versions and capabilities, followed by `tools/list`, which returns tool definitions. Once the task is finished, `disable_server("salesforce")` disconnects the server and releases its context.

General-purpose agents gain the most from this approach, because the user's intent is not known in advance. Such an agent begins with a minimal set of always-on servers and adds others as the work demands. Agent skills fit in as a second trigger for connection: a skill file can declare the MCP servers it needs, and the host connects them only when that skill is invoked.